**Which verdict holds at `tool.judge`**

At `tool.judge`, the Claude Code event fired before auto mode asks its classifier, the sec-default mod ranks answers this way. A deny holds over a person's plugin's ask. A built-in's or an organization's verdict holds over the plugin's rewording. The plugin's own deny stands. Where the classifier gave no verdict, the plugin's ask stands unless a host answers it or a ceiling caps the tool. A held block goes on as the classifier's own, and the plugin's ask is not kept for it.